**Q: I'm fairly new to Claude and I'm on the Free plan. If I do one of these Anthropic Interviewer sessions, does what I say actually tell Anthropic anything about what people like me want?**

Yes. Understanding the wants and needs of its users is one of the purposes for which Anthropic uses the responses. Anthropic Interviewer is a research survey tool powered by Claude, and it conducts detailed user research interviews automatically on the Free, Pro and Max plans.

Your answers have a second use as well: the responses supply data that Anthropic gathers for analyzing the societal and economic impacts of AI.